A policy file with many correct rules and one mistake can still be rejected entirely on GitHub pull requests. Claude Approvals, the check that reports who has yet to approve a pull request, treats the file as a unit: if it reports even a single problem, such as "this is not YAML" or "a condition has no NOT", none of the file can be used. These messages are called refusals, and each one that appears has to be corrected before the policy file is usable again.